**Q: New to Claude Code on Bedrock. If I pass a plain Anthropic model ID and never set up any mapping, what actually gets sent? A coworker on Mantle says theirs went out unchanged.**

On Amazon Bedrock, Google Cloud's Agent Platform, and Mantle, Claude Code resolves an Anthropic model ID that has no `modelOverrides` entry to a provider-specific ID, provided the provider supports that model version. (`modelOverrides` is the setting for mapping Anthropic IDs to provider IDs yourself.) Your coworker's result fits Mantle's limit: it supports only a subset of versions. For an ID outside that subset, Claude Code sends the raw ID to Mantle without mapping it, unless a `modelOverrides` entry covers that ID.